**Custom skill: written once, applied on every match**

A custom skill for Claude is authored a single time. From then on, Claude applies it whenever a request matches the skill's description, the text in the skill's `SKILL.md` file that says what it does and when to use it. This holds for the author and for anyone the author shares the skill with. A request that does not match the description does not load the skill.